**Q: What stops Claude Opus 5.6 from wiping a directory or swamping my machine once it's been told to make commands faster?**

Anthropic's slow-command reminder, a system message sent after a command runs long, closes with explicit limits:

```text
Don't save time in a way that could overload the computer, damage the user's project, or make the results less reliable. Before deleting something you didn't create, look at what it contains, and ask first if it holds anything the user didn't mention. Still ask for authorization when you normally would, and keep working if the user asked you to.
```

These lines rule out shortcuts that strain the computer, hurt the project, or weaken results. They tell the model to inspect anything it didn't create before deleting it, and to ask you when the contents include something you never mentioned. Normal authorization requests continue, as does work you asked it to keep doing. Keep these sentences when you send the reminder.